**Quick sanity check on my math: 10 million tokens in and 2 million out on Claude Opus 4.7. What's the bill? I heard batching only discounts the prompt side.**

At base prices the bill is $100. Claude Opus 4.7 charges $5 per million input tokens and $25 per million output tokens, so 10 million input tokens cost $50 and 2 million output tokens cost another $50.

What you heard about batching is wrong: the Batch API's 50% discount covers input and output alike. That works out to $2.50 per million input tokens and $12.50 per million output tokens on Claude Opus 4.7, so the same workload submitted as Batch API requests comes to $25 plus $25, or $50 in total.